Staff-only workloads have their own answer when you link a cloud account in Anthropic's Verification Portal. An assistant for your team, help with writing code, and data analysis for yourself all qualify. For an AWS account or a Google Cloud project that runs such work, pick **Internal use** when the portal asks about the account's purpose. Certain access levels are limited to that answer. Anthropic support has to step in if the answer ever needs changing, and a company with both internal and customer uses should keep them in separate accounts.